**When a bucket review should reach your account team**

Two findings need action when you review customer-owned storage for missed organization webhook events (Claude API, beta). First list your buckets, then examine those covered by Anthropic's daily check. A bucket that failed its latest check shows `status.healthy` as `false`; handle it just as you would after receiving a storage event such as `external_storage.failed`. A bucket whose last check is more than 2 days in the past, visible in `status.last_checked_at`, should be reported to your Anthropic account team.